**Q: It's billed as a "customer success story," so I assume the Solve Intelligence and Blitzy webinar skips anything that went wrong?**

That assumption doesn't match what Anthropic lists for it. The on-demand webinar "Building Products on Claude Opus 4.7 — A Customer Success Story with Solve Intelligence and Blitzy" names "Honest lessons learned" as one of its topics, and that topic explicitly includes what didn't work at first. The two teams also share what surprised them and which design decisions made the biggest difference. Alongside those points, Solve Intelligence and Blitzy discuss what makes the model capable for their use cases and the challenges they navigated while building on Claude, so both the strengths and the early setbacks are on the agenda.